Given a rule ID (`fdrl_...`), a service account ID (`svac_...`), and a JWT path, where does each go in a Claude SDK profile for Workload Identity Federation? All three are nested in one object:

```json
{
  "type": "oidc_federation",
  "federation_rule_id": "fdrl_...",
  "service_account_id": "svac_...",
  "identity_token": {
    "source": "file",
    "path": "/var/run/secrets/anthropic.com/token"
  }
}
```

That object is the value of the profile's `authentication` key. Keep `organization_id`, `workspace_id`, `version`, and `base_url` (for example `https://api.anthropic.com`) outside it, as top-level fields.